**The backend behind one of my Claude API tools goes down now and then. I've been sending back an empty result when it does. Is there a proper way to report the failure?**

Yes. When a client tool (one that your own code runs) throws an error during execution, put the error message in the `content` of a `tool_result` block and add `"is_error": true`. The block goes in a `user` message, and its `tool_use_id` matches the `id` of Claude's `tool_use` block:

```json
{
  "role": "user",
  "content": [
    {
      "type": "tool_result",
      "tool_use_id": "toolu_01A09q90qw90lq917835lq9",
      "content": "ConnectionError: the weather service API is not available (HTTP 500)",
      "is_error": true
    }
  ]
}
```

Send it in a new request, after an `assistant` message that holds Claude's previous `content` unchanged.